Global routing, the Claude in Amazon Bedrock endpoint type that dynamically uses all available AWS regions with no pricing premium, works with ten models. Four are Opus models: Claude Opus 4.7, Claude Opus 4.8, Claude Opus 5, and Claude Opus 5.5. The other six come in pairs: Claude Haiku 4.5 and Claude Haiku 5.5, Claude Sonnet 5 and Claude Sonnet 5.5, and Claude Fable 5 and Claude Fable 5.1.